# Code review: a context-update helper for Claude Managed Agents

The change under review adds two Python helpers for Claude Managed Agents (beta, header `managed-agents-2026-04-01`). One pushes system-level context into a session, and the other fetches tool history.

```python
def send_timezone(client, session):
    client.beta.sessions.events.send(
        session.id,
        events=[
            {
                "type": "system.message",
                "content": [
                    {
                        "type": "text",
                        "text": "The user's current timezone is America/New_York.",
                    },
                ],
            },
        ],
    )

def tool_history(client, session):
    return client.beta.sessions.events.list(
        session.id,
        types=["agent.tool_use", "agent.tool_result"],
    ).data
```

**Comment 1, approved shape.** `send_timezone` builds the event correctly: a `system.message` type with a `content` list of text items.

**Comment 2, blocking.** The helper sends the event alone and ignores session state. When the session sits idle with a `requires_action` stop reason, meaning tool events are pending, the API rejects a lone `system.message`. The event has to trail a tool result event in the same request. Either let callers supply the tool result so it goes first in `events`, or call the helper only after the pending tool events are resolved.

**Comment 3, on the suggested workaround.** Adding a `user.message` to the request does not get past the rule in general, since that combination is rejected too. Sessions with async tools are the exception: while idle with `requires_action`, they can accept a `user.message` with the `system.message` placed after it.

**Comment 4, for the planned port.** The filter in `tool_history` is `types` in Python. The Go and C# versions need `Types`, curl test commands need `types[]`, and CLI scripts need `--type`.